**Three flows that a Zoom Virtual Agent iOS app handles**

Exit, common and handoff are the three flows for which an iOS app running Zoom Virtual Agent in a `WKWebView` registers message handlers. Registering them sits alongside loading the campaign URL, injecting `window.zoomCampaignSdkConfig`, and handling URLs in navigation delegates. This list of steps is the integration model given by `virtual-agent/ios`, a skill in the partner-built Zoom plugin for Claude in Anthropic's knowledge-work-plugins GitHub repository.